**How to install Claude for Outlook for yourself and find its button**

These steps add Claude for Outlook, the add-in that places Claude in your Outlook inbox and calendar.

1. Go to the Claude for Outlook listing on Microsoft AppSource.
2. Select "Get it now".
3. In Outlook, open or select an email.
4. Select the Claude button and sign in with your Claude account.

Desktop Outlook may not show the add-in right away. Restart Outlook if the Claude button is absent.

The button is labeled Claude in every client, but its location differs.

**Outlook on the web and new Outlook on Windows.** Open or select a message. Choose Apps on the message's action bar, or More apps on the ribbon, and then choose Claude. For a button that stays on both the ribbon and the action bar, select More apps on the ribbon, right-click Claude, and select Pin.

**Classic Outlook on Windows.** In the View tab, set the Reading Pane to Right or Bottom first; Microsoft states that add-ins are unavailable otherwise. Select a message and look for Claude on the Home tab of the ribbon. Failing that, select All Apps on the ribbon, then Claude. The Simplified Ribbon keeps All Apps behind the ellipsis button. A message that is open in its own window has its own ribbon, so look there.

**Outlook on Mac.** In the View menu, set the Reading Pane to Right or Below, which Microsoft likewise states is needed for add-ins to be available. Select a message, then select Claude on the toolbar. If it is not there, select the toolbar's ellipsis button and then Claude.